**Who reviews flagged cases when Anthropic Human Review is off**

Automated safety monitoring still finds cases in an arrangement where Anthropic Human Review is never on, and the organization's own team reviews them. That arrangement gives eligible organizations Zero Data Retention with Claude's most capable models and puts encrypted copies of prompts and responses (Sealed Safety Data) in storage the organization owns. Its name is Enterprise Frontier Safeguards, a Messages API feature. Internal tools list cases, read flagged messages and submit the team's response through the Safety Cases API. Extending the arrangement to eligible customers requires being an approved company and is called Enterprise Frontier Safeguards for customer traffic.